At a mapping company, data engineer Sunniva works with Claude through Google Cloud (Anthropic managed) and signs in with `gcloud`. A prototype is over, and she wants to remove the agent setup it used with the Google credentials she already has.

The beta Delete Environment call on Google Cloud (Anthropic managed) goes to `claude.googleapis.com`. The URL contains her project, the `global` location and her workspace ID, followed by `/invoke/v1/environments/` and the environment's ID. The bearer token comes from `gcloud auth application-default print-access-token`:

```bash
curl https://claude.googleapis.com/v1/projects/$ANTHROPIC_GOOGLE_CLOUD_PROJECT/locations/global/workspaces/$ANTHROPIC_GOOGLE_CLOUD_WORKSPACE_ID/invoke/v1/environments/$ENVIRONMENT_ID \
    -X DELETE \
    -H 'anthropic-version: 2026-10-21' \
    -H 'anthropic-beta: managed-agents-2026-04-01' \
    -H "Authorization: Bearer $(gcloud auth application-default print-access-token)"
```

Sunniva sets `ANTHROPIC_GOOGLE_CLOUD_PROJECT`, `ANTHROPIC_GOOGLE_CLOUD_WORKSPACE_ID` and `ENVIRONMENT_ID` first, and the shell fetches the access token inline when the command runs.